A procurement lawyer installed a legal plugin this morning, skipped the setup, and immediately asked whether a team may use an AI tool to summarize supplier emails. Instead of a verdict she gets a note that nothing has been configured.

This is intended behavior of the use-case-triage skill in Anthropic's ai-governance-legal plugin (claude-for-legal repository). The practice profile, a CLAUDE.md file, is what tailors the use case registry, red lines and governance tiers to her practice. If it still contains `[PLACEHOLDER]`, the skill tells Claude to offer two choices:

- Run `/ai-governance-legal:cold-start-interview`, described as taking 2 minutes, to configure the profile and get tailored triage.
- Say "provisional" to triage against generic defaults, with every output tagged `[PROVISIONAL — configure your profile for tailored output]`.

The second choice lets her see what the skill does before committing.